# Schema sketch: SIEM columns for an attestation activity

A parser that loads Security posture activities from the Claude Compliance API Activity Feed into a security information and event management (SIEM) system works on elements of the response's `data` array. This is one such element:

```json
{
  "id": "activity_01Hq7ZtYc4Vb2NmKx8RsPd3W",
  "type": "org_security_control_attestation_updated",
  "created_at": "2026-10-20T15:04:00.220114Z",
  "organization_id": "org_01JuY4bkwkH1x4PodBJaWmh2",
  "organization_uuid": "91012d09-e48b-438e-a489-1bebfd8fa6f9",
  "actor": {
    "type": "user_actor",
    "email_address": "priya@example.com",
    "user_id": "user_01WxYzAbCdEfGhJkMnPqRsTu",
    "ip_address": "192.0.2.34",
    "user_agent": "Mozilla/5.0..."
  },
  "control": "directory_sync_enabled",
  "action": "attested",
  "status": "accepted_risk"
}
```

The fields fall into four groups.

| Group | Fields | Content in this activity |
|---|---|---|
| Identity | `id`, `type` | An ID with the prefix `activity_`, and the activity type |
| Organization | `organization_id`, `organization_uuid` | An ID with the prefix `org_`, and a UUID |
| Change | `control`, `action`, `status` | The subject, the event and the value |
| Person and time | `actor`, `created_at` | Who attested, and when, in UTC |

The change group needs three separate columns because each field answers a different question. `control` names the security control, which is a single recommended setting or practice. `action` reports what happened to the attestation for that control, an attestation being a person's recorded statement about it. `status` carries the value of the attestation.

The `actor` is a nested object, so a flat table needs several columns for it. Here its `type` is `user_actor`, and `user_id` and `email_address` identify the person who attested. The object also includes `ip_address` and `user_agent`. In this `attested` activity, `created_at` is the time at which that person attested: 15:04 UTC on 20 October 2026.